**Two plugin versions in a row with no usable verdict**

Contacting support is the right step when two conditions hold together: a newly stored plugin version got the same inconclusive content scan result as the one before it, and nothing in the files is left to change. Before that point, the remedy in the Plugins API is to store a new version and read its scan. The result that calls for this sequence is `completed` with `unknown`.